**Three places an image mistake can surface: custom sandboxes for self-hosted Claude Managed Agents**

A custom sandbox image supplies everything that a worker, the process running an agent's tool calls, depends on in its per-session container. The requirements take effect at different stages, and only some of them come with a check.

**During the build.** The worker's `bash` reads a terminal description named `d/dumb`, and `TERMINFO` has to name the directory that contains it. The location varies with the base image:

| Base | `TERMINFO` |
| --- | --- |
| Alpine with `bash` installed | `/etc/terminfo` |
| Another base, such as Debian or Ubuntu | `/lib/terminfo` or `/usr/share/terminfo`, whichever holds `d/dumb` |

A test line stops the build if the file is missing. It protects the setting only when both lines name the same directory. For a base that stores the file under `/usr/share/terminfo`, the pair reads:

```dockerfile
ENV INPUTRC=/etc/inputrc TERMINFO=/usr/share/terminfo HISTFILE=/dev/null
RUN test -r /usr/share/terminfo/d/dumb
```

**At startup and in tool use.** Every image needs Git 2.38 or later, `curl`, `jq`, and ripgrep. The last of these is the program behind the worker's `grep` tool. Kubernetes adds one package, an `nc` with support for `-z`, `-w`, and IPv6, because the sandbox's startup checks rely on it.

**Nowhere visible to the client.** Repositories are cloned by `cma-with-repositories`, a script from the release archive that runs ahead of the worker. Having Git in the image is not enough. If the worker starts without that script, the session proceeds with no repository, and the client receives no error. Confirm that the start command includes it, as in `cma-with-egress cma-with-repositories ant beta:worker run ...`, or that the image runs the archive's `kubernetes/sandbox/worker.sh`, which launches the worker that way.